**Worked example: checking boxes on a Claude Quickstarts pull request**

Suppose a developer has fixed a bug in the Financial Data Analyst, one of the projects in the anthropics/claude-quickstarts GitHub repository. That quickstart uses Claude with interactive data visualization to analyze financial data via chat. The developer tried the fix by hand and updated a unit test, and now fills in the three checkbox lists of the repository's pull request template.

The first list, headed Quickstart, has four choices: Computer Use Demo, Customer Support Agent, Financial Data Analyst and N/A. The developer marks the project that the fix touches.

```markdown
## Quickstart
- [ ] Computer Use Demo
- [ ] Customer Support Agent
- [x] Financial Data Analyst
- [ ] N/A
```

Next is Type of Change. Five categories are on offer: bug fix, new feature, documentation update, code refactoring, and other, which comes with the request "please describe." A bug fix has its own box, so Other stays empty.

```markdown
## Type of Change
- [x] Bug fix
- [ ] New feature
- [ ] Documentation update
- [ ] Code refactoring
- [ ] Other (please describe):
```

Testing, the third list, begins with a comment asking the contributor to describe the testing done, and then gives three boxes. Since this developer updated a unit test and tested by hand, two of them apply.

```markdown
## Testing
<!-- Describe the testing you've done -->
- [x] Added/updated unit tests
- [x] Tested manually
- [ ] Verified in development environment
```

The developer also writes a short account of those tests under the Testing heading, as the comment requests.